Elin's nightly configuration report crashed on a missing key. She runs operations for a travel booking startup, and her script assumed that the Claude API's organization settings would always say whether Access Transparency is on.

That information lives in `access_transparency`, an optional, read-only field returned by the beta Get Compliance Settings endpoint, `GET /v1/organizations/compliance_settings`. It is a `BetaAccessTransparency` object whose `type` is `"enabled"` or `"disabled"`:

```json
"access_transparency": {
  "type": "disabled"
}
```

Two conditions must both hold for the field to appear. The request has to send the header `anthropic-beta: efs-2026-10-01`, and Access Transparency has to be available to the organization. Otherwise the field is omitted. Elin should add the header and still let her script handle a response without the key.